**Code review: confirmation branch beside the Managed Agents session tool runner (Python)**

The change under review adds `client.beta.sessions.events.tool_runner` to a Claude Managed Agents client built on `AsyncAnthropic`. The runner executes allowed custom tools, while the author's async event loop handles approvals. The loop tests for paused calls like this:

```python
if (event.type == "agent.tool_use" or event.type == "agent.mcp_tool_use") and event.evaluated_permission == "ask":
```

**Comment 1: custom tools are missing from the condition.** The runner never sends confirmations, so your loop has to confirm custom tool calls too. Widen the `"ask"` test:

```python
if event.type in ("agent.tool_use", "agent.mcp_tool_use", "agent.custom_tool_use") and event.evaluated_permission == "ask":
```

Keep this branch to confirming. Executing the tool belongs to the runner, so don't call it from the loop.

**Comment 2: the `auto` policy does not make the branch optional.** An `evaluated_permission` of `"ask"` marks a call that is paused for the client. It appears under `always_ask`, and also under `auto` when no determination was reached.

**Comment 3: unattended runs.** The PR description says this job runs overnight with no operator. The `user.tool_confirmation` event takes `tool_use_id` set to `event.id` and a `result` of `"allow"` or `"deny"`. With no one watching, the answer should be `"deny"`.

**Comment 4: blocking in the approval function.** For daytime runs, your approval function waits on terminal input. Neither that function nor an async tool may block when the async runner is in use. Move the wait into `asyncio.to_thread`.

**Comment 5: SDK version.** Please upgrade `anthropic` to the latest release before merging. Older versions of the runner can run a call that was denied, which would undo the denial this loop sends.